The cloud environment and the self-hosted sandbox are the two places where a Claude Managed Agents (beta) agent's tools can run. They differ in who secures the sandbox: Anthropic for cloud, you for self-hosted. Two things stay the same under either option, namely the compliance coverage of Managed Agents and the length of time it keeps session history.